To pass a mind map on to other people, a MindMeister user can have their AI assistant produce either a link that allows viewing only or an exported copy as PDF, PNG, DOCX or TXT. Both options come from the MindMeister MCP server, the connector between the workspace and the assistant, and both depend on the assistant first being authorized.